**Reach and role requirement of `flagged_messages:read`**

An access token carrying `flagged_messages:read` lets you read the flagged messages that Anthropic lists in a Safety Case, a review it sends your organization. This applies on Claude Platform, where the Safety Cases API is in beta as part of the Compliance API. Getting the token requires the admin role in your Claude Console organization. The token isn't confined to a workspace: one obtained for a single workspace still covers all workspaces in its organization.